An event planner, Noor, dragged a budget spreadsheet and a folder of venue photos from her desktop into a Cowork project. She wondered whether Claude would work on her originals.

Cowork handles the two differently. An individual file is copied into the project's first folder, so the project has its own copy of the spreadsheet there. A folder is mounted as an additional project folder, one more local folder that Claude can read and write in the project's sessions. The venue photos therefore join the project as that folder.

Later she dragged in a contract that already sat inside one of the project's folders. A file or folder already inside a project folder stays where it is and is neither copied nor mounted.